Two Go services at a fitness coaching startup both call the Claude API. They were written by different people at different times, and the engineering lead wants an inventory of which API version each one uses. Searching the application code for a version date turns up nothing.

All Claude API requests use an API version. With the Anthropic Go SDK, that version follows from the SDK: requests use whichever API version was current at the release of the SDK's major version. The lead therefore needs to find out which major version each service depends on.

One service has this import:

```go
import "github.com/anthropics/anthropic-sdk-go/v2"
```

That module path belongs to major version 2, and version 2.0.0 is the first to use API version `2026-10-21`. The lead records the second service's SDK major version in the inventory as well.